**An MCP App view that fails to start after a display mode change**

One reason for an MCP App view not starting in Claude is an unrecognized display mode in the view's script. A view is one rendered instance of the app's UI. A developer aiming for the side panel might guess at a name like `sidebar`, but the MCP Apps SDK doesn't define that value, and listing an undefined value in `availableDisplayModes` keeps the view from starting. A working list for a view that supports both modes is:

```ts
{ availableDisplayModes: ["inline", "fullscreen"] }
```